An operations manager preparing a budget meeting wanted one number: how much time do people get back when software condenses long message histories for them? Anthropic's customer case study on Slack gives a figure. It reports that Slack's summarization and recap features, which are built on Claude models, saved the average user 97 minutes per week. Summaries cover channels and threads and highlight key decisions and action items, while recaps give a concise overview of priority discussions across channels. When she put the figure on a slide, she kept its terms intact: 97 minutes, per week, for the average user, from summarization and recap features specifically, as reported by Anthropic in its case study about Slack.